# Decision guide: adapting the Zoom plugin's Comprehensive Network Diagnostic Pattern

The Zoom plugin for Claude includes an example, the Comprehensive Network Diagnostic Pattern, that runs a network diagnostic with a `Prober` object from the Zoom Probe SDK (`@zoom/probesdk`). Four questions come up when adapting it.

**Are prober.js and the prober.wasm loader custom hosted?**
If so, `jsUrl` takes the location of the custom hosted prober.js and `wasmUrl` takes the location of the custom hosted prober.wasm loader. These are the first two arguments of `prober.startToDiagnose`, and both are optional. The example leaves them as empty strings:

```javascript
const jsUrl = "";   // optional custom hosted prober.js
const wasmUrl = ""; // optional custom hosted prober.wasm loader
```

**Does the interface need a realtime chart?**
The pattern's notes point to the stats callback, the function passed as the last argument of `startToDiagnose`, as the thing to use for realtime charting. That recommendation comes with a condition, which is that the callback should stay lightweight.

**Might the diagnostic have to end before it finishes?**
The example covers this case with `stopEarlyAndCollect()`. A partial result comes from awaiting `prober.stopToDiagnose()`. The function calls `prober.cleanup()` only afterward, and the partial result is its return value.

```javascript
const partial = await prober.stopToDiagnose();
prober.cleanup();
return partial;
```

**How should application code read the final report?**
The notes answer in one line: "Wrap final report fields behind adapter layer for version drift." An adapter layer is code that stands between the report and the rest of the application, so other code reads the report's fields through the adapter. The pattern recommends this as a guard against version drift.